`helm template` prepares a Helm upgrade of a Claude Enterprise MCP tunnel by rendering the chart to a file. Run it from the directory that holds `values.yaml`, using the chart version and digest you verified:

```bash
helm template mcp-tunnel \
  oci://us-docker.pkg.dev/anthropic-public-registry/charts/tunnel:<chart-version>@<chart-digest> \
  -n mcp-tunnel \
  -f values.yaml > rendered.yaml
```

Then read `rendered.yaml`. Go on only if each `image` in it has a digest that you verified or built for this release.